**Failing calls, a working script and no explanation in the events**

Scripts are still open, their new tool calls fail without leaving events, and no event says why. On the primary thread of a Claude Managed Agents (beta) session with async tools, one stop that fits is reported only on idle events, so a busy script delays the report. Sending a message can erase it altogether: the agent may read the message while scripts are open, and then no event mentions the stop. Calls keep failing until a response from the agent no longer refuses. The stop in question is a refusal.